`$client->beta->environments` in the Claude PHP SDK has two methods for reading Managed Agents environments, the objects that a session references through `environmentID`. `list()` is called without arguments and lists the environments. `retrieve()` takes an environment ID as its positional argument and fetches that specific environment. Both methods belong to the SDK's beta namespace.

```php
$environments = $client->beta->environments->list();
$env = $client->beta->environments->retrieve($environment->id);
```